**Q: Subcommands for `/corporate-legal:matter-workspace`?**

There are five. In the corporate-legal plugin of Anthropic's claude-for-legal repository, the command's argument hint is `<new | list | switch | close | none> [slug]`, and the skill dispatches on the first token of `$ARGUMENTS`. A slug is a matter's short name.

```
/corporate-legal:matter-workspace new <slug>
/corporate-legal:matter-workspace list
/corporate-legal:matter-workspace switch <slug>
/corporate-legal:matter-workspace close <slug>
/corporate-legal:matter-workspace none
```

The `new` subcommand creates a matter workspace, and `list` shows the matters with their status and an active flag. Use `switch` to set the active matter and `close` to archive one. With `none`, the plugin detaches from any active matter and works at practice level only.